Seeing which service accounts are members of a given workspace in the Claude API means sending a GET request to that workspace's `service_accounts` path, with no service account ID on the end:

```
GET /v1/organizations/workspaces/{workspace_id}/service_accounts
```

An Admin API key is not accepted here, so the request needs an OAuth access token scoped to `org:admin`. This beta organization API endpoint is called List Service Account Workspace Members.